Carlos lost a morning's uncommitted work to a hard reset and now wants Claude Code to check with him before a few destructive shell commands, without interrupting him for everything else.

A mod's `tool.call` hook on the Bash and Monitor tools can pick those commands out with one regular expression:

```javascript
const RISKY = /\brm\s+-rf?\b|\bgit\s+reset\s+--hard\b|\bgit\s+push\b.*--force/
```

It matches `rm -r`, `rm -rf`, `git reset --hard`, and `git push` with `--force`. The first line of the hook lets every other command through without a question:

```javascript
if (!RISKY.test(e.command ?? '')) return next(e)
```

Here `e.command` is the shell command, and `next(e)` passes the call on. For a match, the hook goes on to ask the user with `$.ui.ask`. The pattern isn't complete: it misses other spellings such as `git push -f`, which would pass without a question.